**Cancelled waits**

A wait is the period in which a stored Claude Enterprise plugin version is held back until its content scan completes. An upload through the Plugins API that becomes the served version cancels any wait. The version that had been waiting is then served only if someone chooses it. Its scan is not visible on the plugin object, whose `content_scan` covers the served version alone. Read the version itself:

```
GET /v1/organizations/plugins/{plugin_id}/versions/{version}
```